**Send limits for Claude's file transfers**

File transfers with connectors (beta) cap what Claude can send to a connected app, and the caps differ by where you work. Claude Code on your computer sends files of up to 500 MB each, up to eight files at a time. Chats and Claude Code on the web send up to 10 files at a time and up to 500 MB in total, and files you attach there can be up to 400 MB each. An app can set a lower size limit or accept only some file types.